When should an agent begin a workflow run, the background execution of its program for dispatching many agents and merging their results? In the dynamic workflows beta of Claude Managed Agents, announced October 9, 2026, the developer gives the agent that guidance. After enabling the feature through the agent's `multiagent` field, the developer writes the instruction in the agent's system prompt.